HireOtto Marketing Skills is a plugin listed in the Claude marketplace and made by HireOtto. It supplies marketing workflows for five platforms: Google Ads, LinkedIn Ads, GA4, Search Console and Google Tag Manager. The plugin includes nine marketing skills, among them ga4-performance-review, google-ads-account-health and gtm-tracking-implementation.